**Q: My change to a Claude API app looks slightly faster, but the timings bounce around a lot between calls. What do I report?**

If the difference is inside the noise, meaning no larger than the ordinary variation in your timings, report "can't tell". The claude-api skill's `/claude-api latency-optimize` workflow asks for exactly that conclusion, because such a measurement doesn't show that the wait fell, and a change needs that evidence to be called a win.

The same holds for the investigation as a whole. When the finding is that nothing should be altered, the answer is "no changes recommended". Both statements count as results in this workflow, so you don't need to present a small, noisy difference as an improvement just to have something to show.